**I'm iterating on a listener in the email-agent demo from anthropics/claude-agent-sdk-demos. Do I have to reload it by hand after every edit?**

During development, no. Listeners in the email-agent demo, the TypeScript files that respond to email events, support hot-reload: they reload when their files change. If you edit the example Finance Email Labeler at `agent/custom_scripts/listeners/finance-email-labeler.ts` and save it, that file change triggers the reload of the listener. Hot-reload is one of the benefits the demo lists for its listener pattern, and it is described specifically as a development-time behavior.